**`mcp-remote` sign-in over SSH in Claude Desktop: first steps**

`mcp-remote` prints the sign-in link for an MCP server in a Claude Desktop SSH session. These steps assume a Linux remote machine and an entry in your computer's `claude_desktop_config.json` that runs `mcp-remote` without an `env` block. In a remote terminal, list your processes:

```bash
pgrep -u "$(id -un)" -af '^[^ ]*node [^ ]*/mcp-remote '
```

Run `kill` with the PID that starts each line containing your server's URL. In the same terminal, start the server's command and leave it running, for example:

```bash
npx mcp-remote https://mcp.example.com/mcp
```

Open the link under `Please authorize this client by visiting:` in your computer's browser and approve the sign-in.